`POST /v1/organizations/apps/projects/claude_proj_.../tags` is the Admin API endpoint, in beta, that sets the tags on a Claude Enterprise project. The path takes the project's `claude_proj_` ID, and the body maps each tag name to its value. The key needs the `read:project_tags` and `write:project_tags` scopes.

```
POST /v1/organizations/apps/projects/claude_proj_.../tags
anthropic-version: 2026-10-21
anthropic-beta: ce-project-tags-2026-10-09

{"tags": {"cost_code": "CC-1042"}}
```

This request gives the project's `cost_code` tag the value `CC-1042`.